How much is there to relearn? A wedding-venue booking team asks this before putting its calendar-checking agent on a timer. They already know how to configure a session and fear that a timed job brings a separate set of concepts.

Only two parts are new. A scheduled deployment in Claude Managed Agents (beta, header `managed-agents-2026-04-01`) bundles everything a session needs: an agent, an environment, and optionally files, GitHub repositories, memory stores and vaults. It then adds `schedule`, which says when to fire, and `initial_events`, which kick off each run. As Python keyword arguments to `client.beta.deployments.create`, the additions look like this:

```python
initial_events=[
    {
        "type": "user.message",
        "content": [{"type": "text", "text": "Check next month's bookings for clashes."}],
    },
],
schedule={
    "type": "cron",
    "expression": "0 20 * * *",
    "timezone": "America/New_York",
},
```

File and GitHub resources need a cloud environment.